On the developer's laptop, a public library's catalog assistant works. In a freshly built staging container it stops with an error before answering anything. The assistant is written in Python, reaches Claude through Amazon Bedrock, and was just upgraded to v1.0 of the Claude Python SDK. The laptop has an AWS region configured, and the container has none.

The cause is a change to `AnthropicBedrock`, the SDK's client class for Amazon Bedrock. Before v1.0, it defaulted to `us-east-1` when no AWS region was configured. Starting with v1.0, released on August 20, 2026, it raised an error in that case instead.

The fix is to configure an AWS region in every environment where the assistant runs. A deployment that had been relying on the old default keeps the same region by configuring `us-east-1` explicitly.